A release engineer named Tomasz opens a pull request that touches two areas of a GitHub repository, each covered by a different sign-off rule. He wonders whether the lighter rule or the heavier one will decide, and where the rules get read from.

His organization uses Claude Approvals, the pull request check in public beta for Team and Enterprise plans as part of Claude Ship. It evaluates a pull request in three steps. First it reads the policy, the repository file of approval rules, on the default branch. Next it finds the rules that apply and takes the strictest. Then it counts approvals.

For Tomasz, the heavier rule decides. The outcome shows up on the pull request as a check and a comment from Claude giving the reasons. An approving review appears as well, but only if the policy allows one.